Two engineers reviewing a pull request for a fitness coaching app disagree. One wrote the Claude model name and service tier as bare Ruby symbols, and the other believes that only the library's long named constants will be accepted.

Either form is valid in the Anthropic Ruby SDK. Enum parameters, those with a set of named values, have a "relaxed" type that takes an enum constant or its literal value. The difference is that constants preserve the tagged type information, which Sorbet uses to see the symbol as belonging to its enum.

```ruby
anthropic = Anthropic::Client.new

# Constants
anthropic.messages.create(
  max_tokens: 1024,
  messages: [{role: "user", content: "Hello, Claude"}],
  model: Anthropic::Model::CLAUDE_OPUS_5_6,
  service_tier: Anthropic::MessageCreateParams::ServiceTier::AUTO
)

# Literals
anthropic.messages.create(
  max_tokens: 1024,
  messages: [{role: "user", content: "Hello, Claude"}],
  model: :"claude-opus-5-6",
  service_tier: :auto
)
```

The pull request works as written, and switching to constants would keep the tags.